Kwame maintains software for a courier depot. Dispatchers click a row in an in-chat table to see more about an order, and he sees no reason for Claude to think about a simple lookup like that.

His table is an MCP app widget, and `app.callServerTool({ name, arguments })` from `@modelcontextprotocol/ext-apps` fits. As the messaging reference in Anthropic's `build-mcp-app` skill explains, it calls a tool on the MCP server directly, bypassing Claude, and returns the tool result.

```js
const result = await app.callServerTool({
  name: "fetch_order_details",
  arguments: { orderId: "1234" },
});
```

Here `name` is the tool on his server and `arguments` holds its inputs. The reference recommends the method for data fetches that don't need Claude's reasoning and names three: pagination, detail lookups and refreshes. A "next page" button on the dispatch table can use it too.